# How to Report a Prompt's Size Before and After Context Editing

A script can measure a saved conversation against a clearing configuration without generating a reply. The Claude API's token counting endpoint accepts the same `context_management` parameter as a message request, so it previews the prompt's token use once context editing (beta, header `context-management-2025-06-27`) has been applied.

**Step 1: send the conversation to the counter.** In the Python SDK the method is `client.beta.messages.count_tokens`.

```python
preview = client.beta.messages.count_tokens(
    model="claude-opus-5-6",
    messages=saved_messages,
    betas=["context-management-2025-06-27"],
    context_management={
        "edits": [
            {
                "type": "clear_tool_uses_20250919",
                "trigger": {"type": "input_tokens", "value": 30000},
                "keep": {"type": "tool_uses", "value": 5},
            }
        ]
    },
)
```

**Step 2: label the two numbers correctly.** The top-level `input_tokens` is the edited size. The untouched size sits one level down, inside `context_management`.

```python
before = preview.context_management.original_input_tokens
after = preview.input_tokens
print(f"{before} -> {after}, saved {before - after}")
```

**Step 3: subtract in the right direction.** Savings equal the original count minus the final count. A response with `original_input_tokens` of 70,000 and `input_tokens` of 25,000 prints a saving of 45,000 tokens.

**Step 4: consider a minimum.** Clearing tool results invalidates cached prompt prefixes, so a small saving may not justify it. The `clear_at_least` option of `clear_tool_uses_20250919`, written for example as `{"type": "input_tokens", "value": 5000}`, sets a floor on the tokens cleared per activation. It is unset by default. With a floor in place, a prompt can exceed `trigger` and still lose nothing, since the API skips the strategy when it can't clear that many tokens.